A sports journalist's research tool has `claude-fable-5-2` juggle league tables, match reports and player profiles in separate tabs. The developer sat down to write friendly messages such as "Now viewing tab two" and couldn't find where they belong.

They have no place in the tab actions. His driver is a subclass of `BetaAbstractBrowserToolset20260801`, part of the browser toolset in the Claude Python and TypeScript SDKs (beta), and its four tab members have fixed return shapes:

- `new_tab` returns a tab entry.
- `switch_tab` returns a tab entry.
- `list_tabs` returns a list of tab entries.
- `close_tab` returns nothing.

For all four, the only thing Claude reads is the `browser_state` block, which the SDK builds from the driver's state report. His effort is better spent on `_browser_state` (`browserState` in TypeScript), which has to return every open tab.